Open questions in a product requirements document (PRD) can end up in a list that no one acts on. Naming who takes them next prevents that, since every unresolved item gets a clear owner. When Claude Cowork drafts the PRD, the user supplies that owner in the prompt by saying whom the questions are flagged for, as in the instruction "flag every open question for design review".